**My error handler treats any `404` on a cross-organization plugin read as "malformed ID". Is that a safe assumption?**

It isn't. In the Claude Enterprise Plugins API, a malformed `organization_id`, meaning a value that is neither a UUID nor an `org_` ID, returns `400`. A `404` points to other causes:

- The named organization is not under the key's parent organization.
- The Plugins API is not available to the named organization.
- The key can't read linked organizations, as with a `read:plugins` key, and it named an organization other than its own.

A key with no organization of its own also gets `404` on every request while the Compliance API is off. For that `400`, fix the value; for `404`, check the key and the target organization.